Samuel builds a code-review system in which a lead agent hands files to 30 helper agents, all using the same 4 tool servers. He would like the lead agent to look up the available tools once and hand the answer down.

That is the outcome of SEP-2567, the Final Model Context Protocol (MCP) proposal created 2026-03-11 that removes protocol sessions. While `tools/list` results could differ by session, each subagent had to ask each server, giving `O(subagents × servers)` calls, or 120 here. Without sessions the same workload is `O(servers)`: Samuel's orchestrator calls `tools/list` once on each of the 4 servers, caches the results, and every subagent inherits them at zero cost.

Cached lists are invalidated on the signal from SEP-2549, a server-advertised TTL (time to live) plus `notifications/*/list_changed`. Samuel should check the current MCP specification for changes made after finalization.